**For errors in a plugin command, stating what went wrong is enough, isn't it?**

That covers only the first of three parts. The best practices in the plugin-dev plugin's command-development reference say error messages in Claude Code plugin commands should explain what went wrong, suggest how to fix it and offer alternatives. One of its example messages names the problem and then shows the correct invocation:

```markdown
ERROR: Both environment and version required. Usage: /deploy [env] [version]
```

A separate practice in the same list says commands should handle edge cases, and it names four: missing files, invalid arguments, failed script execution and missing dependencies.